# Worked example: restoring a withdrawn wait tool in the Claude Messages API

An application uses async tools for a custom report tool. Early in the conversation, a call returned a running result (a `tool_result` with `status: "running"`), and its final output came afterward as a late result, meaning a further result for the same call. With the work finished, the developer withdrew the wait tool through a `tool_removal` block, which is a mid-conversation tool change. The next request failed with a 400 error containing:

```text
must leave the wait tool available after its last message
```

The developer had assumed that finished calls no longer need the wait tool. The API looks at what `messages` contain. As long as a running or late result is in there, the wait tool has to be available after the last message, and it makes no difference that every call has ended.

The repair is a `system` message placed at the end of `messages`, after the last `user` message:

```json
{
  "role": "system",
  "content": [
    {
      "type": "tool_addition",
      "tool": { "type": "tool_reference", "name": "wait" }
    }
  ]
}
```

This block only points by name to the wait tool's entry in `tools`. The entry must stay there, because a `tool_addition` block can't define the wait tool.

Since this application doesn't use a message thread, it keeps the new `system` message in `messages` on all later requests. On a thread, the block goes in the continue request that sends the result. A thread request that sends a result can also fail with a 404 `thread_not_found`, which is a separate error from this 400.